Draft the X, escalate, get more facts, watch and wait, something else: these five default branches form a decision tree of next steps that leaves the pick to the user. They are meant as a starting point rather than fixed options, so Claude is told to adapt them to whatever was just produced. The tree is specified in the `## Outputs` part of the law-student plugin's CLAUDE.md, and closing with it is an instruction of the `exam-forecast` skill in Anthropic's claude-for-legal GitHub repository.